After a fitness-plan generator on GKE moves its sandboxes to the no-internet setting, they stop starting. The log blames the cluster's ordinary DNS address, which puzzles the engineer, because his policies deny sandboxes access to it.

A node-level cache may be answering. In self-hosted Claude Managed Agents, a sandbox in `egress.mode: closed` refuses to start if it can reach a DNS server on its node, and its `worker` container logs `refusing to start: this pod can still reach` with the address. NodeLocal DNSCache can respond at the cluster DNS address as well as at `169.254.20.10`.

The fix has two parts. Turn off NodeLocal DNSCache, or LocalDNS if the cluster is on Azure Kubernetes Service (AKS). Then update any `gke.dns` value in `cma-values.yaml` to match. A line like this one, set while the cache was on, no longer describes the cluster:

```yaml
gke: {dns: nodeLocalCache, kubeDnsUpstreamIP: <address>}
```